**How to Start an Update with `/matter-update`**

`/matter-update` is the skill in the litigation-legal plugin of anthropics/claude-for-legal for logging an update on a matter, noting a development or recording a status change against the portfolio. It adds a dated event to the matter's history file and refreshes the matter's log row, and it also handles risk re-assessments, deadline shifts and settlement authority changes.

1. **Name the matter.** The arguments take this shape:

   ```
   /matter-update [slug] [brief event description]
   ```

   The slug is the matter's identifier, and it is required. If you leave it out, the skill has Claude ask for it and show a short list of recently updated matters.

2. **Make sure the matter has been through intake.** The skill's conflicts gate, which it calls "unbypassable," tells Claude to check `_log.yaml` for the slug before logging. A missing slug means refusal, with a message that begins: "I don't see [matter slug] in the matter log." Run `/litigation-legal:matter-intake` first so that the conflicts check runs and the workspace exists. Before intake, the matter has no `history.md` to receive an entry.

3. **Know which files are involved.** All of them sit under `~/.claude/plugins/config/claude-for-legal/litigation-legal/`:

   ```
   matters/_log.yaml
   matters/[slug]/history.md
   matters/[slug]/matter.md
   CLAUDE.md
   ```

   The first holds the matter's row, and the second is the append target. The third is read for reference, with an instruction not to rewrite it. The fourth supplies risk calibration if your update re-assesses risk.